Whitespace handling in the Claude API's preserved-thinking check depends on position. The check, active on models such as Claude Mythos 5.1 and Claude Opus 5.5 or later, decides whether replayed `thinking` blocks still match the conversation before them. Leading and trailing whitespace of a text block is ignored. A text block containing only whitespace is ignored as well. Interior whitespace is compared, so a space or line break changed between words of already-sent text counts as a difference.